**Q: Hours-long test suite behind an MCP server. What breaks with one plain tool call?**

The call times out. SEP-1686, the Model Context Protocol Tasks proposal created 2025-10-20, described an MCP server wrapping Amazon's internal test infrastructure. It could not run a suite and stream its logs simultaneously without a single hours-long tool call, which would time out on either the client or the server.

As a result, agents could not look into test failures until the entire suite had finished, potentially hours later. The server's workaround for logs was a tool that read a range of log lines, and no workaround existed for executing test runs. SEP-1686 is a historical record of the experimental tasks feature (pollable requests with deferred results) in the `2025-11-25` specification.